# Troubleshooting calls to Get Compliance Group

These entries cover points that can trip up a first integration with the Claude API endpoint `GET /v1/compliance/groups/{group_id}`.

**"I put the group's name in the URL."**
The path parameter `group_id` expects an ID, not a name. It is a string in tagged ID form, for instance `rbac_group_abc123`. A name such as "Engineering Team" is something the endpoint returns in the `name` field. `group_id` is the endpoint's only path parameter.

**"Which headers does this endpoint define?"**
Two are listed for it. `anthropic-version` is a string, with `2026-10-21` as the value in Anthropic's example request. `x-api-key` is also a string, and it is marked optional.

**"If `x-api-key` is optional, where does the key go?"**
Anthropic's example request leaves `x-api-key` out and authenticates through the `Authorization` header instead. It takes a compliance API key from the environment variable `ANTHROPIC_COMPLIANCE_API_KEY` and sends it as a Bearer token:

```bash
-H "Authorization: Bearer $ANTHROPIC_COMPLIANCE_API_KEY"
```

If you copy that pattern, check that the variable is set in the shell that runs curl and that the header is in double quotes, since single quotes stop the shell from expanding the variable.

**"My loop over the group's roles crashed."**
Look at the raw `roles` value. The field carries the role IDs assigned to the group, such as `rbac_role_01HtCd4mFoAseWS3RnzKcwE7`, as an array of strings, yet it is also allowed to be null. Test for null before iterating over the list or counting its entries.